**What am I supposed to hand my team after a `/claude-api build-eval` run? I was about to whip up a little HTML index of the results myself.**

Hand them the generated `report.html`. In the claude-api skill's eval workflow, that file is the deliverable, and neither the raw JSON results nor a hand-rolled HTML page replaces it. One of the skill's two report builders produces it from the eval's flow directory, `.claude/hillclimb/<flow>/`. The full viewer is `build-report.mjs`, which is usually absent because it isn't extracted with the skill, and the lite builder is `build-report-lite.mjs`, which always is. Both run with `node` or `bun`. Only when neither runtime is installed does the deliverable change, and then it becomes a markdown table plus trace file paths.